**`shared.anchor_task` in ELA lessons**

`shared.anchor_task` is the `lesson.json` key under which Anthropic's `k12-lesson-plan-creation` skill registers the anchor text or shared writing prompt of an ELA lesson. It has two fields:

```
{teacher: <how to introduce/read it aloud>, student: <the task as the student reads it,
  or null when the launch is purely oral>}
```

The `teacher` field explains how to introduce the text or prompt or read it aloud. The `student` field carries the task in the words students see, and it is null when the lesson's launch is purely oral.